**Letting `marketplace.json` decide which plugins install**

For the catalog file to mark individual plugins as automatic in Claude Desktop on 3P, serve the `url` marketplace from your inference gateway's or bootstrap server's origin and set `"auto_install"` or `"required"` beside the plugin's `name`, as in this partial plugin listing:

```json
{
  "name": "expense-policy",
  "installationPreference": "required"
}
```

The plugin's archive also needs a `sha256`. Leave the configuration entry at `"available"`, since `"auto_install"` or `"required"` there applies to all plugins, and with `"by_plugin"` any level the entry assigns a plugin replaces the catalog's. This arrangement is per-plugin auto-install from a trusted origin.